# Code review: a custom MCP client for `claude mcp serve`

The client under review connects to Claude Code running as a stdio MCP server. It configures the server with `"command": "claude"` and `"args": ["mcp", "serve"]`, then sends these Bash arguments:

```json
{
  "command": "npm test",
  "run_in_background": true
}
```

**1. Startup fails with `spawn claude ENOENT`.** The client cannot find the `claude` command. Replace the configuration's `command` value with the full path of the executable, which `which claude` prints on macOS or Linux.

**2. The client waits for a completion signal that never comes.** Claude Code doesn't notify the client when a background command ends, and it appends nothing to the output file named in `backgroundOutputPath` (a field that needs Claude Code v2.1.295 or later). Add a marker:

```json
{
  "command": "npm test; echo DONE",
  "run_in_background": true
}
```

Treat the command as finished when `DONE` appears in the file.

**3. The polling code never sees the end of a long log.** It passes `Read` only `file_path`. Use two calls, which work at any file size. First send `offset` `1` and `limit` `1` and take `totalLines` from the result. Then send `offset` equal to `totalLines` minus nine with `limit` `10`, and search those last ten lines for the marker.

**4. Tool calls run with no approval step.** The server only exposes Claude Code's tools. User confirmation for individual tool calls has to be implemented in this client, so add it before merging.